`IBODataEvent` is the listener interface for breakout room (BO) data changes in the Zoom Windows Meeting SDK. An app implements it and registers an instance on the Data role's `IBOData` object through `SetEvent`. Three callbacks report changes: `onBOInfoUpdated(const zchar_t* strBOID)` for a single room's info, `OnBOListInfoUpdated()` for the room list, and `onUnAssignedUserUpdated()` for the list of unassigned users. The second name begins with a capital O.

```cpp
class BODataEventListener : public IBODataEvent {
public:
    void onBOInfoUpdated(const zchar_t* strBOID) override {
        std::cout << "[BO] Room info updated: " << strBOID << std::endl;
    }
    void OnBOListInfoUpdated() override {
        std::cout << "[BO] Room list updated" << std::endl;
    }
    void onUnAssignedUserUpdated() override {
        std::cout << "[BO] Unassigned user list updated" << std::endl;
    }
};

// Register: data->SetEvent(new BODataEventListener());
```